Claude Opus 4.7, like every later Opus model, treats `temperature`, `top_p` and `top_k` as forbidden fields on Claude API version `2023-06-01`: a request that includes one receives a 400, even when the value equals the default. Four other models are less strict on that version. Claude Sonnet 5.6, Claude Sonnet 5.5, Claude Sonnet 5 and Claude Haiku 5.5 reject these sampling parameters only when the value differs from the default. API version `2026-10-21` removes the distinction by rejecting all three parameters on every model.